A game studio's technical director wants programmers to run only the Claude Code extensions the studio rolls out, without losing their status lines.

The `allowManagedModsOnly` option of `sec-default`, Claude Code's built-in security default for organizations, does this. A mod is a plugin whose behaviour lives in a hooks module. With the option on in managed settings, only mods the organization deploys through managed settings and mods built into Claude Code load. A hooks module that a person installed, named with `--plugin-dir`, or keeps in their mods folder stays out whenever it loads or reloads. One already running when the option is set keeps running until then.

Settings hooks, status lines and `/goal` are not touched. Programmers can also still use `claude plugin test`, which is not covered: it runs a mod's tests in an engine of their own and loads nothing into a session.